**Tokenizer headroom: up to about 35 percent**

The tokenizer, which determines how many tokens a text takes, differs between Claude Opus 5.6 and Claude Opus 4.6, 4.5 and 4.1. On Claude Opus 5.6 the same text can need up to about 35 percent more tokens. Three things need headroom as a result: `max_tokens` (Java and PHP: `maxTokens`; C# and Go: `MaxTokens`), compaction triggers and cost estimates. Client-side estimates should be compared with token counting.